Claude skills differ from custom instructions in scope and in size. Custom instructions are general preferences that apply to everything Claude does for a user, while a skill is specific to a certain type of work and activates only when relevant. A skill can also hold far more detail: extensive instructions, complete reference libraries and detailed frameworks that would clutter custom instructions. The rule "When creating financial models, use this validation framework" lives in a skill, since it concerns financial modeling and nothing else.